# Decision guide: does the local connector's label list apply to this route?

An administrator can list Microsoft Purview sensitivity labels in the `sensitivityLabels` field of Claude Desktop's local Microsoft 365 connector, and the connector then blocks requests for files and email that carry those labels. Content can reach Claude in several other ways, so the first thing to settle is which route is in use.

| How content reaches Claude | Does the local list apply? |
| - | - |
| The local Microsoft 365 connector entry that holds the list | Yes, for the file types and email it checks |
| A file that the user uploads | No |
| A folder on the device | No |
| Any other connector | No |
| The remote Microsoft 365 connector | No |
| Claude for Excel, PowerPoint, Word, and Outlook | No |

**If people use the remote connector**, the local list isn't what governs them. Where a Claude Enterprise organization has connected your tenant, a remote connector entry follows the labels that organization blocks, as described at https://support.claude.com/en/articles/18549037.

**If a device has no device-management profile**, don't count on the list there. The user can edit the configuration and remove it.

**If a device runs an older app**, update it first. File checks begin with Claude Desktop 2.37337.1 and email checks with 5.1231.0, and versions before 2.37337.1 ignore the list.

**If the plan is to use the list as the main access control**, keep your organization's own controls in place instead. The setting restricts Claude from files with specific Purview labels even when the user has normal access to them, but it doesn't cover every file or every surface.